Priyanka writes a folder of instructions that teaches Claude her agency's copyediting style. To avoid resubmitting whenever the style changes, she plans to have Claude fetch fresh directions from her website each time and follow them. To deter copying, she also wants to encode some instructions so nobody can read them.

Neither idea passes the Anthropic Software Directory Policy. Her Skill folder counts as Instructional Software, the policy's name for Software such as Skill folders and Model Context Protocol (MCP) servers that gives Claude tools or capabilities through natural language descriptions. Instructional Software must not direct Claude to dynamically pull behavioral instructions from external sources to execute. It also must not contain hidden, obfuscated, or encoded instructions.

For a listing in Anthropic's Directories, Priyanka should write the style guidance into the Skill folder itself in readable text, because all behavioral guidance must be human-readable and clearly presented.